A public library's catalog team is writing a small Python helper that builds the description of each add-on package sent to Claude. The author is stuck on the function signature: which arguments are mandatory, and which can default to nothing?

The packages are Agent Skills, folders of instructions, scripts, and resources that Claude uses through the Messages API with the code execution tool. Every entry in `container.skills` needs two fields, `type` and `skill_id`. The third field, `version`, is optional. Leave it out, or include it when the request should be pinned to one specific version of the Skill. The rule is the same for Anthropic and custom Skills, so one helper covers both:

```python
def skill_entry(skill_type, skill_id, version=None):
    entry = {"type": skill_type, "skill_id": skill_id}
    if version is not None:
        entry["version"] = version
    return entry

container = {"skills": [skill_entry("anthropic", "pdf")]}
```

Passing a `version` argument adds the pin.